Hana develops software for a roadside assistance dispatcher. Her C# weather function takes an input called `state`, and she wants to record that it means a US state code. So far the explanation lives only in a code comment.

In the C# SDK for the Model Context Protocol (MCP), a tool is a function that an LLM can call with user approval, and a tool parameter is described with a `[Description]` attribute placed directly before it:

```csharp
[McpServerTool, Description("Get weather alerts for a US state code.")]
public static async Task<string> GetAlerts(
    HttpClient client,
    [Description("The US state code to get alerts for.")] string state)
```

The `Description` beside `McpServerTool` covers the whole tool, while the one before `string state` covers that single parameter. The method sits in a class marked `[McpServerToolType]`, in a file importing `ModelContextProtocol.Server` and `System.ComponentModel`.